`products[]` and `group_by[]` are list parameters in the Claude Enterprise Analytics API, and the square brackets are part of how they are written. Each occurrence carries one value, so a list of two values means the parameter appears twice in the query string. This filter selects chat and Claude Code:

```
products[]=chat&products[]=claude_code
```

A third product would be a third `products[]=` pair, joined with another `&`.